It is release week, and a backend developer hits his cap halfway through a refactor in the terminal. Last time this happened, he stopped and waited for the reset while the deadline crept closer. His engineering director wants people to be able to finish what they started.

On the Claude Team plan, the answer is usage credits: prepaid credits that let members keep working after they reach the usage included with their seats. The organization enables them and pays in advance. Once enabled, they work for all seat types, Standard and Premium alike, and they cover Claude, Cowork and Claude Code.

With credits in place, the developer can continue his refactor in Claude Code past his included limit. Since this is an organization-level step, the director should arrange it before the next crunch.